A stargazing app labels constellations in 1800x1200 night-sky photos. Paying members are served by a Claude 4.7 model and free users by an earlier Claude model, through one shared conversion function. Free users see every label displaced, and no error appears anywhere.

Claude models have two sets of image limits. Claude 4.7 and later models form the high-resolution tier, which allows 2576 px on the long edge and 4784 visual tokens before any resize. All other models form the standard tier, with 1568 px and 1568 tokens. Visual tokens are counted as `ceil(width / 28) * ceil(height / 28)`, which is 2795 for these photos.

Claude 4.7 therefore processes the photo at full size, while the standard-tier model downscales it. The conversion function has to take its limits from the model that was actually called, because using the wrong tier silently shifts every coordinate.